**Q: After we upgraded our Claude apps gateway, some people suddenly have MCP servers from another team's policy. We use `policy_mode: layered`. Is that expected, and can I stop it for one group?**

It is expected from gateway v2.1.321 on. In layered mode, `managedMcpServers` entries from matching policies add up by name, so an upgrade can give users more servers, along with the credentials stored in those servers' `headers`. To stop a policy from taking servers from the policies listed below it, set `managedMcpServers` to `{}` in its `cli` or `code` block:

```yaml
    - match: { groups: [eng-contractors] }
      cli:
        managedMcpServers: {}
```

That cutoff applies to servers from the policies beneath it, so check where the policy sits in the `policies` list.